**Claim extraction in the Clinical Trial Forecast skill**

Clinical Trial Forecast is a skill in Anthropic's anthropics/life-sciences GitHub repository. It estimates the probability that a registered clinical trial meets its goal, and its final phase writes a report and then checks and corrects each headline claim. The claims have to be pulled out of the report before they can be checked, and that claim-extraction step follows a prompt kept in `clinical-trial-forecast/reference/inline_prompts.md`.

The step reads the report from a file. Its input is the whole of `report/claims_source.md`, which holds the report up to its first Appendix heading. Because the skill's claim checkers may use outside sources, each extracted claim also receives a public restatement.

The prompt describes the report as a probability-of-technical-success forecast and directs Claude to the headline claims "that a skeptical reader would want checked." Five groups qualify:

1. Every bottom-line, summary or thesis bullet.
2. Every issue heading that asserts a fact.
3. Every quantitative fact that carries a recommendation or an estimate.
4. Every stated simulation parameter value with its justification, if the report has a model.
5. Every recommendation.

The list has a ceiling. Claude returns up to MAX_CLAIMS claims, where MAX_CLAIMS is the number given in the brief for the claims step, and it places the most decision-relevant claims first.